Pause, execute, resume: that is the cycle when code in the code execution container calls a tool. The container stops, the call is carried out either client-side (by the developer's harness) or server-side (on Anthropic infrastructure), and the script receives the result and continues. Claude sees none of these per-call results in its context, only the output that the script produces at the end. This behavior defines programmatic tool calling (PTC) on the Claude API.